A session in the Docker self-hosted sandbox demo of anthropics/claude-quickstarts stalls if its agent uses a server-default toolset. Such a toolset contains tools the worker does not own, so the session is left waiting on them. The worker here is `ant beta:worker run`, which serves the session's tools from within the Docker container. To avoid the stall, the agent file `agents/sandbox-demo.md` must declare the toolset that this worker serves, which is `agent_toolset_20260401`:

```yaml
tools:
  - type: agent_toolset_20260401
```